**`RestClient` in the Java MCP `WeatherService`**

`RestClient` is the REST client that `WeatherService` uses to query the National Weather Service API in the Spring AI Java weather server for the Model Context Protocol (MCP). The constructor builds it with the base URL `https://api.weather.gov` and two default headers, `Accept` and `User-Agent`:

```java
private final RestClient restClient;

public WeatherService() {
    this.restClient = RestClient.builder()
        .baseUrl("https://api.weather.gov")
        .defaultHeader("Accept", "application/geo+json")
        .defaultHeader("User-Agent", "WeatherApiClient/1.0 (your@email.com)")
        .build();
}
```